A doctoral student in ecology has settled her analysis plan before the field data arrives, and she worries that once results come in she will be tempted to adjust the plan quietly to fit them. She wants the plan locked, with any later change out in the open.

MethodSeal, a plugin listed in the Claude marketplace, addresses this. It lets a user pre-register a methodology, meaning the method is written down in advance, and then hash-seal it. After that, a pre-tool-use hook, which is a check that runs before a tool call, blocks any edit to the frozen files unless the change is logged in the open first.

Her plan can still change, but only in a fixed order. She logs the change openly, and then the edit to the sealed files is allowed.